**The two auth counts are independent**

`managed_auth_distinct_user_count` (users on Enterprise Managed Auth, an organization-managed credential) and `individual_auth_distinct_user_count` (users on their own individual credential) are independent counts in the Claude API's Get Connector Usage response. They do not partition a connector's users. A user whose requests that day used both kinds of credential is included in both, and a user whose requests used no stored credential is included in neither. The fields come from `GET /v1/organizations/analytics/connectors`, available on a Claude Enterprise plan with a `read:analytics` API key.